**Connecting to a hosted tool server that needs a sign-in**

Dele's analytics team hosts a tool server on the web rather than on each laptop, and it expects users to sign in with OAuth. He wants Claude Code to use it and to pull one of its documents into a prompt without copying the text by hand.

The server speaks MCP, the Model Context Protocol, and Claude Code 1.0.27 (June 18, 2025) added what he needs. That release supported Streamable HTTP MCP servers, added OAuth for remote MCP servers over both SSE and HTTP, and let MCP resources be @-mentioned. Dele can therefore refer to the server's document in his prompt with an @-mention.

Version 1.0.35 (June 25, 2025) followed with support for MCP OAuth Authorization Server discovery. `claude --version` tells him whether his installation includes both releases.